Three appended messages, all with `role: "system"`, can have different beta requirements on Claude Fable 5.2 through the Claude API. The first holds only text, and nothing has to be enabled for it:

```json
{"role": "system", "content": "Primary working directory: /repo/worktrees/x (was /repo)"}
```

The second sets `clear_at` so that it applies to one turn, which needs `mid-conversation-system-clear-at-2026-08-21`. The third reports that a tool arrived or went away. Arrivals use `tool_addition` and withdrawals use `tool_removal`, and both fall under the same beta, `mid-conversation-tool-changes-2026-07-01`.